**Where the message format goes in a C# request**

The place for a message's format changed on 2026-01-29. Before that date the Anthropic C# SDK used `output_format`, and the release of that day switched to sending the format in `output_config` instead. The same release gave C# developers support for Structured Outputs in the Messages API. Both changes belong to version 12.3.0 of the SDK.